**Shutting off Approvals for an entire Claude organization**

For the widest shutdown of Claude Approvals, covering your whole Claude organization, a person holding the Claude Ship Admin permission or an Owner role opens claude.ai/admin-settings/claude-ship, which is **Organization settings > Claude Ship**. The **Approve** row on that page has the button for it, labeled **Block globally**. The change is reversible: that row's **Allow policy files** button brings the pull request check back. Take the check off GitHub's required lists first.